`cleanupPeriodDays: 0` in settings.json became an invalid value in Claude Code 2.1.89 (April 1, 2026), which rejects it with a validation error. Before that release the value was accepted and silently disabled transcript persistence. This is the entry that triggers the error:

```json
{ "cleanupPeriodDays": 0 }
```